**I heard OffDeal, the investment bank that uses Claude, actually employs more engineers than bankers. Is that right?**

That matches what its CEO reported. Ori Eldarov, CEO and founder of OffDeal, said in Anthropic's case study: "I think we're the only investment bank in the world that has more engineers than bankers." He gave the headcount at the time as well: "We have 5 engineers and 4 bankers right now." The claim to be the only such bank in the world is Eldarov's own belief, which he prefaced with "I think." The numbers describe the team when he spoke. OffDeal is an AI-native investment bank that pairs bankers with software engineers to help founder-led businesses sell their companies.